Claude's Projects feature is used by product managers and designers at Canva to maintain context about product design styles, principles and philosophies. According to Anthropic's customer story, this creates reusable workspaces for consistent outputs and allows teams to build design knowledge repositories for Claude. Samantha Garrett, who heads Canva's internal AI Solutions team, said, "It's enabling people from non-design backgrounds to express concepts in a completely new way."